# Settings written for a terminal, read by the Code tab

Claude Code runs in the terminal and also in the Code tab of the Claude Desktop app. Because the Code tab replaces the terminal interface, a number of settings keys have a different effect, or no visible one, in a local session, meaning a session that runs on the user's own machine. These keys still apply in the terminal, so an administrator can leave them set.

Some of them simply fall away. `awaySummaryEnabled` has no effect. The timeout in `askUserQuestionTimeout` doesn't apply, which leaves a question from Claude open for a user to answer. `showClearContextOnPlanAccept` produces no clear-context option when a user approves a plan.

Others give way to the app's own components. The `@` file picker builds its own file list, so it neither runs the command in `fileSuggestion` nor reads `respectGitignore`. Commands typed after `!` run in a shell that the app chooses rather than the one in `defaultShell`: the login shell on macOS and Linux, and PowerShell on Windows. Claude responds to the output of those commands whatever `respondToBashCommands` says. The model picker, likewise, lists the models available to each user's account instead of following `modelPicker`, and the key that limits that list is `availableModels`.

`companyAnnouncements` works in its own way. With Claude Desktop v5.1231.0 or later, users see a single announcement, picked at random, the first time they open the Code tab after starting the app. The announcements come from the managed source that applies on their computer.